An airline's delay-notice writer passes its Claude API traffic through a company proxy that counts requests by route tag. Flights with two tags were handled by a trick: the code wrote the header name twice, once capitalized and once in lowercase, so that two lines went out. After the move from the `anthropic` Python SDK 0.x to 1.x, the proxy sees only the second tag.

The cause is header merging. SDK 1.x compares header names case-insensitively, and a later entry replaces an earlier one with the same name, so two casings no longer produce two lines. The fix is one header with a comma-joined value:

```python
# Before: relied on both lines being sent
extra_headers = {"X-Route-Tag": "domestic", "x-route-tag": "redeye"}

# After
extra_headers = {"X-Route-Tag": "domestic,redeye"}
```

The edit is needed only where the code depended on both values arriving.